**A script supplies the token, and the server says no**

Lena, a platform engineer, wrote a small script that hands Claude Code a credential for her company's remote MCP server. It is configured as the server's `headersHelper`. A tool call now fails, and she wonders whether Claude Code ever asked the script for a fresh credential:

```text
MCP server "<name>" rejected the credential from its headersHelper (check the helper and run /mcp to reconnect, or to authenticate if the server also uses OAuth)
```

It did. Before showing this message, Claude Code re-runs the helper and retries the call once.

Lena should check that the helper returns a credential the server accepts, then reconnect from `/mcp`, which runs the helper again. If the server also uses OAuth, the message points her to `/mcp` to authenticate.